# Risk register: events that undo an operator's decision

On a self-hosted Claude Managed Agents server, an operator may leave an agent stopped or running and later find the opposite. This register lists four triggers that involve no user message.

**R1. Database restore.**
*Effect:* A restore discards any pause request or forced stop that is newer than the backup. Agents that were stopped can work again.
*Control:* Plan for keeping pauses through a restore whenever one is scheduled.

**R2. Risk detection check.**
*Effect:* An agent that was paused automatically and then unpaused can be paused again by the next check.
*Control:* Assign the unpause to an administrator, the only role that can lift an automatic pause. Tell console users that the action is labeled **Resume**.

**R3. Budget change.**
*Effect:* A session that stopped at its budget can carry on with its turn when someone raises or removes the budget.
*Control:* If the turn must stay stopped, copy the session's files and then archive the session. This works without a new pause.
*Residual risk:* Archiving can't be reversed, and the session can lose `/workspace`.

**R4. Schedules and workflow runs.**
*Effect:* After an unpause, the agent's scheduled deployments start sessions again. Separately, a workflow run that ends after the unpause, at its time limit for example, can lead the agent to start a turn.
*Control:* Ahead of the unpause, pause or archive the deployments that shouldn't run. End the runs of each session, and hold off until they are gone from the list of open runs.